Before a board meeting, a nonprofit treasurer finishes the annual budget she built with Claude. The board secretary asks for a PDF to attach to the agenda, and the treasurer searches the download options without finding that format.

Her budget lives in Claude Sheets, the spreadsheet built into Claude, which is in beta on Pro, Max, Ultra, Team, and Enterprise plans. PDF export is not available yet in Claude Sheets. A sheet can be downloaded as an .xlsx file or a CSV file, and "Send to" lets her continue working in another tool.

If board members only need to read the numbers, she can share the sheet instead. She opens it, clicks "Share," and uses "Anyone with the link." That link opens only for people signed in to Claude, and they can only view the sheet.